A `404` from the Access Transparency transparency log endpoints (beta, part of the Compliance API) has four possible meanings: the request sent no key, the key is neither a Compliance Access Key nor a Console Admin API key, a valid key has no log to read, or the requested position is unavailable. The no-log case covers an organization outside the key's scope, an organization that does not exist, and one whose log has not yet been created. By design, these three cannot be told apart.